**Retrieving an organization's cost in USD across a date range**

To see cost in US dollars as it changes over a span of dates, the Claude API offers an endpoint among its beta organization analytics endpoints. A client reaches it by sending a GET request:

```
GET /v1/organizations/analytics/cost_report
```

The API reference describes it as "[Legacy] Get cost in USD over time across a date range," so it carries a Legacy marking. It appears on the Cost Report page under the name Get Cost Over Time.